Technical writer Joon uploaded what he considered pure text to his Claude Enterprise organization: a few skills, with no hooks, settings or servers. The result is rated higher than he expected, and one skill contains a shell line starting with an exclamation mark.

That line explains the `reach` value on the Plugin object in the Claude Plugins API. A version that is not `remote` is `privileged` when the text of any skill or command contains a shell command marked with `!`, because Claude Code can run such a command when it loads that text. Text that could become one when an argument or plugin option is filled in counts as well. Other Markdown files can count too: any file named `SKILL.md`, or every Markdown file if the server cannot tell which ones Claude Code would load. The API is Claude Enterprise only, excluding Claude Console and HIPAA-readiness-enabled organizations.